Seventy-five formulas sounded like a lot to Kwame, a developer wiring a valuation agent into his firm's workflow, and he wondered whether some cells would come back blank. The dcf-model skill in Anthropic's anthropics/financial-services repository does not allow that. It requires three 5×5 sensitivity tables, 25 cells each, with a formula in every cell that recalculates the implied share price for that combination of assumptions. Claude is told to write them programmatically in a nested loop over the row and column values, and never to skip the step or leave placeholder text. The skill's pseudocode, where DCF stands for discounted cash flow and WACC is the discount rate:

```python
# Pseudocode for populating sensitivity table
for row_idx, wacc_value in enumerate(wacc_range):
    for col_idx, term_growth_value in enumerate(term_growth_range):
        # Build formula that uses wacc_value and term_growth_value
        formula = f"=<DCF recalc using {wacc_value} and {term_growth_value}>"
        ws.cell(row=start_row+row_idx, column=start_col+col_idx).value = formula
```